Rosa, who writes scheduling software for a chain of gyms, wrapped her Claude calls in `catch (AnthropicException e)`. When a user cancelled a slow request, the exception sailed past her handler, and she suspects a bug in the library.

The behavior is intended. The Anthropic C# SDK deliberately keeps some exceptions outside the `AnthropicException` family. Cancellation and client-side timeouts surface as `OperationCanceledException` or `TaskCanceledException`. Argument errors at public entry points are `ArgumentNullException` or `ArgumentException`. Operations that a platform client can't offer throw `NotSupportedException`. Rosa adds clauses for the cases she cares about:

```csharp
catch (AnthropicException e) { /* SDK family */ }
catch (TaskCanceledException e) { /* ... */ }
catch (OperationCanceledException e) { /* ... */ }
```

If she later moves to a platform client and calls an operation it can't offer, she will see `NotSupportedException`.